Claude Tag, the product in which Claude works in Slack channels, keeps its settings on claude.ai, divided among several pages that each own one kind of setting. The admin page covers access and behavior. The usage page holds spend limits. The **Configure** link on Claude's channel replies in Slack leads to that channel's instructions. Personal connectors decide which of a member's own tools apply in DMs and for that member's own tasks in channels. Claude Managed Agents is not set up on any of these pages; it has its own configuration on the Claude Platform.